`IZoomSDKAudioRawDataDelegate` is the Zoom SDK class that a C++ application on Linux subclasses to receive raw audio. The subclass overrides `onMixedAudioRawDataReceived(AudioRawData *data)` and reads the samples through `data->GetBuffer()` and `data->GetBufferLen()`. The Zoom plugin's Raw Recording guide gives the format as 16-bit PCM, 16kHz or 32kHz, mono, and its example appends each buffer to a file:

```cpp
class AudioRawDataDelegate : public IZoomSDKAudioRawDataDelegate {
public:
    void onMixedAudioRawDataReceived(AudioRawData *data) override {
        // Format: 16-bit PCM, 16kHz or 32kHz, mono
        std::ofstream file("meeting.pcm", std::ios::binary | std::ios::app);
        file.write(data->GetBuffer(), data->GetBufferLen());
    }
};
```